**Worked example: an SMTP password with an apostrophe on Docker Compose**

An operator runs self-hosted Claude Managed Agents on Docker Compose on an Arm host. The mail team has issued the password `it's-a-relay` for the account that will send risk detection alerts, and the `mail` section of the settings file is already filled in.

**Write the password.** The server reads it from `CMA_MAIL__PASSWORD`, which goes in `.env` inside single quotes. A single quote within the password is written as `\'`:

```text
CMA_MAIL__PASSWORD='it\'s-a-relay'
```

Two kinds of password can't be used here: one that ends in a backslash, and one that has a backslash directly before a single quote. This password has neither.

**Pick a time to restart.** The new value applies only after a restart, and a restart fails any risk detection check that is running at that moment.

**Recreate the container.** The operator opens a terminal in which no `ANTHROPIC_`, `CMA_`, `SSL_CERT_` or proxy variables are set, and uses the same `COMPOSE_FILE` value or `-f` options that started the stack:

```bash
docker compose up -d --force-recreate cma-server
docker compose ps cma-server
```

The second command should show `healthy`. If it doesn't, `docker compose logs migrate cma-server` is the next command to run.

**Send a test message.** The `check-mail` command sends one test email and says whether the SMTP server accepted it. Because the host is Arm, the path uses `linux_arm64` in place of `linux_amd64`:

```bash
docker compose exec cma-server /opt/cma-server/bin/linux_arm64/cma-server check-mail \
  -config /etc/cma-server/config.yaml -to alerts@example.com
```

The operator repeats this command for every address in `recipients`, changing the `-to` value each time.